Analyzing an investor's portfolio activity is the only case that calls for the investor role, `company_investing_in_round_of_funding`, when pulling funding rounds from S&P Global data. A deal flow digest almost always needs the view of the companies raising money instead, set with `role="company_raising_funds"` on `get_rounds_of_funding_from_identifiers`. This guidance comes from funding-digest, the skill in the partner-built S&P Global plugin that produces a single-slide PowerPoint summary of recent funding activity.